**Starting and killing background agents in Claude Code 2.1.49**

Killing background agents in Claude Code got a keybinding with two-press confirmation on February 19, 2026: Ctrl+F, added in release 2.1.49. That release also covered the opposite need, an agent that should run as a background task every time. An author gets this behavior by putting `background: true` in the agent's definition.